**What an empty screen does and does not tell you about Security posture data**

Seeing nothing on the Security posture page in claude.ai is weak evidence that nothing is stored. The page holds attestations, which record how an organization stands on its security controls, each with fields and possibly a comment (the written answer saved at the time). Three situations separate what the page displays from what Anthropic keeps.

In the first, Security posture is turned off or is not available to the organization. Nobody can then see attestations or comments on the page, and nobody can clear them there. Anthropic keeps the fields and comments throughout.

In the second, data-handling settings begin to prevent the organization from saving comments. Comments saved earlier stay in storage while the page hides them. The page guards such a comment by refusing a new attestation to that control, although it does so usually and not always. An attestation that predates those settings might therefore carry text that no one can read on the page. Clearing the attestation deletes that text, and a new attestation that is not refused can delete it. Anyone who might need the comment should contact the organization's Anthropic account team first.

In the third, the attestation has been cleared or replaced. The Activity Feed can still hold a separate record of who attested, which also survives deletion of the account or the organization. That record cannot recover a lost comment, because it never contains one.